**`code_execution` versus client tools in the recommended prompt**

`code_execution` is the name of the Claude API tool that runs in Anthropic's sandboxed environment. When an application also supplies its own execution tools, the recommended system prompt assigns `code_execution` to general-purpose computation. It assigns the client-provided tools, bash for example, to work that needs the user's local system, files or data.

```text
- Use the code_execution tool for general-purpose computation in Anthropic's sandboxed environment
- Use client-provided execution tools (e.g., bash) when you need access to the user's local system, files, or data
```